Default effort, the effort level a model runs at when none is set, is not the same for every Claude model. In Anthropic's internal defect-search benchmark on Claude Managed Agents, Claude Sonnet 5.5 and Claude Haiku 5.5 were each left at their own default. For Claude Sonnet 5.5 that level was `high`, and for Claude Haiku 5.5 it was `medium`.